The `tools` field of a Claude Code subagent can restore search tools that macOS, Linux, and WSL sessions leave out by default. If the field lists `Glob` or `Grep` and leaves out `Bash`, the listed tools come back. Normally they return for that subagent only. When the subagent runs as the main session agent, through the `--agent` flag or the `agent` setting, they return for the whole session.